`PermissionResultAllow` is the dataclass that a Python Agent SDK permission callback returns to indicate that a tool call should be allowed.

```python
@dataclass
class PermissionResultAllow:
    behavior: Literal["allow"] = "allow"
    updated_input: dict[str, Any] | None = None
    updated_permissions: list[PermissionUpdate] | None = None
```

`behavior` must be `"allow"`, which is already its default. `updated_input` is modified input to use instead of the original. `updated_permissions` is a list of `PermissionUpdate` objects to apply. The last two fields are optional and default to `None`.